Attackers will scan production systems, and defenders can run that same scanning on staging. To make this routine, Anthropic suggests building automated penetration testing into the continuous delivery pipeline. The suggestion supports a wider principle, that bugs reaching production should be assumed to be found eventually, and it is one of the pre-release testing steps listed in Anthropic's article "Preparing your security program for AI-accelerated offense."